`data.id` in a storage event from Claude API organization webhooks (beta) is the ID of the customer-owned storage bucket, and it starts with `estrg_`:

```json
{
  "type": "event",
  "id": "whe_2b7e9d4c1a6f8035e2d9b6c3a0f51e84",
  "created_at": "2026-12-02T06:41:19.305127Z",
  "data": {
    "type": "external_storage.failed",
    "id": "estrg_01SDCCSbTxrXDpWc1phhtcfK",
    "organization_id": "org_011CZkZBj9RsYd3wNcHvKq6t"
  }
}
```

`external_storage.recovered` identifies its bucket the same way. Neither event gives the cause of the failure or the workspaces using the bucket. `created_at` can include fractional seconds and shows Anthropic's first delivery attempt, not the time of the daily check.